A user watching a Claude Managed Agents agent refactor the wrong part of a codebase will want to stop it before the run finishes. Ordinary text from the user belongs in a `user.message` event, but stopping a run has its own dedicated event type. The application sends that event to the session at `POST /v1/sessions/{id}/events`, and its type is `user.interrupt`.